**Choosing a model when Claude writes the test data**

Having Claude create the inputs for a prompt evaluation means asking for several test cases, and that is why speed matters in the choice of model. For this step, Claude Academy's "Claude with Amazon Bedrock" course recommends picking a faster model, and the example it names is Haiku. The advice applies to automatic generation of the evaluation dataset, which is the alternative to writing test cases by hand.